A postdoc has just sequenced a small set of tissue samples at single-cell resolution. Her lab already has a model trained on a large atlas, and she wants to place her new cells on it without training everything again.

Anthropic's knowledge-work-plugins GitHub repository has a document for this job. Its bio-research plugin contains a scvi-tools skill, and that skill includes a reference file, `scarches_mapping.md`, titled "Reference Mapping with scArches". The file covers using scArches to map query data (her new cells) onto pre-trained reference models without retraining from scratch. Its full path is `bio-research/skills/scvi-tools/references/scarches_mapping.md`.

She would begin with the prerequisites that the file lists:

```python
import scvi
import scanpy as sc
import numpy as np

print(f"scvi-tools version: {scvi.__version__}")
```

From there, Workflow 1 maps a query to a pre-trained reference, and Workflow 2 adds transfer of cell type labels.